# Checklist: tools with side effects on a message thread (Anthropic TypeScript SDK, beta)

Suppose a support agent on a message thread, made with `client.beta.messages.thread(...)`, has a tool that issues refunds. Resumes and retries both affect when that tool runs. Check these points before shipping.

- **Do not rely on `break` to block earlier calls.** When `thread.toolRunner()` resumes a turn (with `resumption` enabled and the `resumption-2026-10-08` beta), it also runs the tool calls from earlier in that turn. They are absent from the message the runner yields, and they run even after a `break`. They are skipped only if they were in the `deferredToolCalls` of an earlier runner on the same thread, which is the case with `runToolsEagerly`.
- **Take over when selection matters.** Finishing the turn with `thread.send()` and then answering its calls in `thread.messages` yourself lets you choose which ones run.
- **Expect a restart after a failed automatic resume.** If the SDK's automatic resume fails, or you leave its stream, the next attempt starts the call over. Tools can run again, and output is billed again.
- **Resupply params on that attempt.** The thread retains the call's container, and its `system` and `tools` when that call created the thread. The call's remaining params and options need to be passed again.
- **Reset a container that the call started.** Before trying again, use `thread.update()` to set `container` to `null`, or to only `{ skills: [...] }` when it has skills.
- **Use `thread.update()` where the runner's setter falls short.** On a resume, going back to the thread's own value or editing a value in place isn't counted as a change by `setMessagesParams()`.